# Code review: filters for a skill usage export

A pull request builds query parameters in Python for `GET /v1/organizations/analytics/skills`, the Claude API endpoint for per-skill usage (Claude Enterprise plan, API key with the `read:analytics` scope).

```python
params = [
    ("date", "2026-03-10"),
    ("filter[]", "product:claude-code"),
    ("filter[]", "product:cowork"),
    ("filter[]", "share_status:shared"),
    ("filter[]", "skill_name:Quarterly-Report"),
    ("filter[]", "skill_name:quarterly-report"),
    ("limit", 5000),
    ("page", 2),
]
```

**Combination logic: correct.** Entries take the form `dimension:value`. Repeating a dimension gives OR, and different dimensions combine with AND, so this reads as (either product) AND the share status AND the skill name. The list is far below the cap of 100 entries. All three dimensions are supported, as are `rbac_group_id` and `user_id`; an unsupported dimension returns 400.

**`product:claude-code`: fix.** The value is `claude_code`. The full set is `chat_cowork_unified`, `chat`, `claude_code`, `cowork` and `office_agent`, and `chat_cowork_unified` is accepted only where Chat and Cowork unified is available.

**`share_status:shared`: fix.** Choose `organization`, `private` or `public`.

**Duplicate `skill_name`: remove one.** Skill names match case-insensitively. If a per-member filter is added later, `user_id` takes the tagged id (`user_...`) emitted in responses.

**`limit` of 5000: fix.** The range is 1 to 1000, with a default of 100.

**`page` of 2: remove.** `page` is an opaque cursor copied from a previous response's `next_page` field.

```python
params = [
    ("date", "2026-03-10"),
    ("filter[]", "product:claude_code"),
    ("filter[]", "product:cowork"),
    ("filter[]", "share_status:organization"),
    ("filter[]", "skill_name:quarterly-report"),
    ("limit", 1000),
]
```